Two engineering managers at a ticketing startup each want Claude's help during outages in Slack. Marcus runs the payments group and Dana runs the mobile group, and each assumes they will build a separate configuration for their own engineers.

The feature they want is Claude Tag on-call, which puts Claude on call for incident response in Slack on the Team and Enterprise plans. They can reach it in two ways: go straight to `claude.ai/oncall`, or open **Code** in claude.ai and click **On-call** in its sidebar.

The page shows one on-call for the whole organization. If both Marcus and Dana can open it, they see the same settings, and so does anyone else with access. Access depends on the plan: any member can open it on the Team plan, while on Enterprise only an Owner or a Claude Tag admin can.